Listing tools, getting a prompt or reading a resource comes after a connection to the Model Context Protocol (MCP) server has been made. In code that uses the beta MCP helpers of the Anthropic TypeScript SDK, a separate package, `@modelcontextprotocol/sdk`, does the connecting. For a local server reached over stdio, import `StdioClientTransport` from its `client/stdio.js` path and `Client` from `client/index.js`, then join the two with `connect()`:

```typescript
import { StdioClientTransport } from "@modelcontextprotocol/sdk/client/stdio.js";
import { Client } from "@modelcontextprotocol/sdk/client/index.js";

const mcpClient = new Client({ name: "my-client", version: "1.0.0" });
const transport = new StdioClientTransport({ command: "mcp-server", args: [] });
await mcpClient.connect(transport);

const { tools } = await mcpClient.listTools();
```